**Questions and answers: errors and warnings in tres-wallets-upload**

The tres-wallets-upload skill, from the TRES Finance plugin for Claude Code, has Claude validate on-chain wallets and preview them before they are sent to Tres Finance.

**What happens when a wallet appears twice in one batch?**
Two rows with the same `(identifier, parentPlatform)` pair, meaning the same address on the same network, are both marked as errors.

**Is a wallet that Tres already holds treated the same way?**
No. It receives a yellow warning, `"Exists (ID: XXXXX)"`, because the TRES API will update the existing record and not duplicate it.

**What if an address belongs to another network?**
Claude is told to flag obvious mismatches. A Bitcoin address on ETHEREUM is one, and a `0x...` address on SOLANA is another.

**How specific are the format rules?**
They are set per network. A STELLAR address starts with `G` and has 56 characters, and a TON address starts with `EQ` or `UQ` and has 48. RIPPLE addresses begin with `r` and run 25–34 characters. CARDANO requires `addr1` and a length above 50. ALGORAND calls for 58 characters of uppercase Base32. NEAR accepts either an ending of `.near` or 64 hex characters.

**Can an upload go ahead with errors in the preview?**
It cannot. Claude tells the user to correct the data and re-paste it first.

**Can it go ahead with warnings?**
Yes, once the user agrees. If existing-wallet warnings are the only issue, Claude asks: "Ready to upload? Existing wallets will be updated. Type **yes** to confirm." A batch in which all rows are valid also needs a typed **yes**.